**Q: I'm not in law school, just teaching myself contracts while I consider a career change. I assume the law-student plugin locks some features for people like me?**

Nothing is locked. In the law-student plugin from Anthropic's claude-for-legal repository, a user who is neither an enrolled student nor a graduate preparing for the bar can use drilling, outlines, writing practice and exam forecasts the same way a student would. The cold-start-interview skill names two changes in framing for this "someone else" role. It has Claude present outputs as study material and not as legal advice, because learning doctrine is not the same as applying it to your own situation. It also has Claude pause if you seem to have shifted from study into a real matter.